While drawing an architecture diagram for a film-festival scheduling app, a developer labels each arrow that leaves the backend. One agent checks screen availability through tools and has the Claude API discard outdated lookups as the conversation lengthens. She wants the label on that arrow to name the exact call and the terms attached to it.

That trimming is context editing, which is in beta and needs the header `context-management-2025-06-27`. The endpoint to which its data handling terms apply is `/v1/messages` when the request includes `context_management`. Both parts belong on the label: the path and the parameter.

For such a request, the terms are these. Context editing is eligible for zero data retention (ZDR), with restrictions applying to Covered Models, and it is not eligible for HIPAA. Her arrow ends up reading "`/v1/messages` with `context_management`."